Claude opened a pull request (PR) for Owen's mapping library, and Owen has spent the afternoon as a courier. He checks for new comments, asks for a fix, waits for the checks, spots a failure and asks again.

For PRs that Claude opened, a team can let Claude babysit the PR to merge. The base is the fix loop that runs through the claude-code-action, in which tagging `@claude` on a review comment gets the comment addressed and the fix pushed. Teams wrap that loop in a custom slash command that does three things:

1. It sweeps the unresolved review comments and failing checks on the PR.
2. It addresses them.
3. It pushes the fixes.

The command keeps going until the PR is green and waiting only on code owner approval. That approval remains a step for a person, required by branch protection.